The only engineer at a kayak tour operator spends most days away from his desk. His booking agents run on self-hosted Claude Managed Agents, and he would like warnings about risky agent behavior to reach his inbox so that he doesn't have to remember to log in.

Risk detection, which reviews the agents that he chooses, can send email alerts. The condition is that email must be set up on the server first. His sequence is to set up email on the self-hosted server, then sign in to its console with the `admin` role, select **Risk detection**, click **Turn on risk detection**, uncheck agents to leave out, and click **Turn on for all agents**. The first check then starts immediately, sends recent session content to his inference provider, and is billed to him.